**Q: Two MCP servers do the same job, and one advertises signatures, attestations and an "SBOM." Does that matter to me?**

It does, and it's a reason to prefer that one for a local install. Those three things are provenance metadata: signed artifacts, build attestations, and SBOMs, short for software bills of materials. Together they let you verify who built the Model Context Protocol server's artifact and what it contains. One practical payoff is seeing which MCP SDK the server uses and at what version. When a vulnerability is announced in an SDK, that information lets you check whether the server includes the affected one. Keep the limit in mind: provenance tells you who you're trusting and what's inside, but it doesn't prove the server will behave well.